**Q: One of my developers gets "You haven't been added to your organization yet" in Claude Code. I figured she needs to reinstall. Right?**

Start on the administrator's side instead, because this message points to two things that you should check. First, confirm that you added her the way your organization's provisioning mode requires, such as JIT or SCIM provisioning. Second, confirm that a seat is available for her. SSO, SCIM provisioning, and seat assignment are configured at the Claude account level rather than in Claude Code's managed settings, so that is where to look. The Claude Enterprise Administrator Guide covers SSO, SCIM, and seat management.